**Procedures over declarations (Agent Skills)**

Favoring procedures over declarations means that an Agent Skill teaches the agent how to approach a class of problems, not what to produce for one specific instance. A declaration answers a single task and is useful only there. A procedure is a reusable method, such as the second block below, which works for any analytical query:

```markdown
<!-- Specific answer — only useful for this exact task -->
Join the `orders` table to `customers` on `customer_id`, filter where
`region = 'EMEA'`, and sum the `amount` column.

<!-- Reusable method — works for any analytical query -->
1. Read the schema from `references/schema.yaml` to find relevant tables
2. Join tables using the `_id` foreign key convention
3. Apply any filters from the user's request as WHERE clauses
4. Aggregate numeric columns as needed and format as a markdown table
```